A market analyst knows from her own job that survey answers are sometimes studied alongside customer account records. Having finished a research interview with Claude in December 2025, she wanted to know what happens when Anthropic looks at her answers together with details from her account.

Her session belonged to Anthropic Interviewer, the research survey tool that runs on Claude Free, Pro and Max. For sessions completed in December 2025, if Anthropic analyzes responses in conjunction with identifiable account information, it does so in an anonymized manner. Aggregation, which combines many participants' data, is one example of a method, and a similar privacy-preserving technique may be used instead. The commitment is conditional: it applies whenever such a combined analysis of responses and account information takes place.